A sewing-pattern marketplace sends its pattern sheets to Claude through an uploader service. A separate reporting role was made read-only on the assumption that it would see names and details but never the documents themselves.

That assumption is wrong on Claude Platform on AWS. File routes map to IAM actions in the `aws-external-anthropic` namespace like this:

```text
POST /v1/files               CreateFile
GET  /v1/files               ListFiles
GET  /v1/files/{id}          GetFile
GET  /v1/files/{id}/content  GetFile
```

The uploader needs `CreateFile`. `GetFile` authorizes both the metadata route and the content download, with no way to separate them. A principal with read-only access can therefore download file bytes, not just list files. If the reporting role should only enumerate uploads, the developer grants it `ListFiles` and leaves out `GetFile` along with any `Get*` wildcard.